Showing Claude's output in real time can significantly improve how responsive an application feels to its users. The Claude Messages API supports this by delivering a response incrementally over server-sent events, with deltas (partial updates) for text, for tool use and for extended thinking. The metric that is particularly relevant in this mode is time to first token (TTFT), the time from sending the prompt until the first token is generated. The feature is known as streaming messages.